A headless Zoom bot gets its audio devices in virtual form. One device, `virtual_speaker`, and another, `virtual_mic`, are created by loading the same module twice with different sink names:

```bash
pactl load-module module-null-sink sink_name=virtual_speaker
pactl load-module module-null-sink sink_name=virtual_mic
```

PulseAudio is launched ahead of those commands:

```bash
pulseaudio --start --exit-idle-time=-1
```

These steps for bots built on the Zoom Meeting SDK for Linux are given in the `meeting-sdk/linux` skill, part of the partner-built Zoom plugin in the anthropics/knowledge-work-plugins repository.